Getting back only one teammate's agent schedules from a self-hosted Claude Managed Agents server takes three ingredients in the list request. Two are betas, `managed-agents-2026-04-01` and `self-hosted-2026-12-01`, which have to travel together; without both, the response covers the scheduled deployments of everybody. The third is the teammate's subject (their `sub` claim unless `subject_claim` selects another), percent-encoded and placed in the `created_by_ids[]` query parameter.